**Q: Claude keeps coming back to ask me whether the work looks finished. How do I phrase a task so it can tell on its own?**

State a quantifiable target. Anthropic's AI-native SDLC playbook, dated August 21, 2026, recommends this so that Claude can check the work without asking the engineer. It gives three sample targets: "All tests in test_status.py pass," "the screenshot matches the attached mock," and "the endpoint returns 200 with the new field." The playbook also advises making verification part of what "done" means. That instruction lives in CLAUDE.md, the repo file Claude reads at the start of a session, and it tells Claude to run the tests before reporting a task complete and to show the output.